**Setting a session budget at creation**

The session budget in Claude Managed Agents (beta) limits a session's spend, and the spend of its workflow runs counts toward it. A workflow run is a background program that directs many agents. The budget has to be set when the session is created, as an existing session can't have one added. Its amount is in cents, so "500" means $5. Reaching the budget pauses runs. Raising or removing it resumes the runs that it paused, except those an interrupt also paused.